In a Go service for a travel-booking platform, an empty status field triggers an email telling the customer that Anthropic turned them down for its safeguards program. That logic reads too much into the empty value.

The field is the customer's Enterprise Frontier Safeguards (EFS) status on Claude Platform, found on the customer's user profile as `programs.efs` (`Programs.Efs` in Go and C#). It is `null` when your organization isn't set up for programs, or when the customer isn't marked as eligible. Some SDK languages spell the empty value differently: `None` in Python and Rust, `nil` in Ruby, and `Optional.empty()` in Java.

A `null` value doesn't say whether Anthropic declined the user profile. For a user profile that has been marked, a decline normally reads `rejected`. The service should stop treating an empty status as a refusal and look for `rejected` instead.